**The `desktop_local_policy_check_failed` event**

`desktop_local_policy_check_failed` is the event that Claude Desktop sends to an organization's collector when Claude Code managed settings on a device replace the Claude Desktop policy and leave out one of its limits. It arrives under the `service.name` value `claude-desktop`. Delivery depends on two settings: the administrator must have set `otlpEndpoint`, and `otlpDesktopLogLevel` must not be `off`. The underlying on-device check requires Claude Desktop 5.1231.0 or later.